**Q: Email invites work on my other Claude artifacts but not this one. Why?**

Two kinds of artifact can't be shared through email invitations, which are in beta on Pro, Max, Ultra, Team, and Enterprise plans. The first is any artifact that connects to other websites. The second is an artifact containing an uploaded file that is either still being checked or failed the check.

You don't need to guess whether one of these restrictions is the cause. Open the artifact and click "Share," and the menu will tell you when the artifact can't be shared by invitation.